**The Customize button for Claude Cowork plugins**

Customize, found at Customize → Plugins → [Plugin name] in Claude Cowork, tailors a plugin that is already installed. Clicking it opens a new Cowork task in which the user and Claude work on the plugin together. The user can direct Claude to specific assets, share context, or upload examples to use as a base. Claude then adapts the plugin in place.